**`ref` and `sha` in git-based plugin sources**

`ref` and `sha` are fields shared by the `github`, `url`, and `git-subdir` plugin sources in a Claude Code `marketplace.json`. `ref` names a branch or tag and defaults to the repository's default branch. `sha` is a full 40-character lowercase commit SHA. When an entry sets both, Claude Code checks out `sha`.

```json
"source": { "source": "github", "repo": "your-org/formatter", "ref": "main" }
```